**Should test traffic and live traffic share the same limits on Claude Platform?**

*Our experiments and our customer-facing app run side by side, and I'd like different limits for each stage. Is there a standard layout?*

Yes: separate the environments with workspaces, which divide API usage within one organization while billing stays centralized. The common arrangement has three:

| Workspace | Used for | Limits |
| --- | --- | --- |
| Development | Testing and experimentation | Lower rate limits |
| Staging | Pre-production testing | Production-like limits |
| Production | Live traffic, with monitoring | Full rate limits |

Keep in mind that a workspace limit can hold a workspace below the organization's limits but cannot raise them. Organization-wide limits always apply, even when the workspace limits add up to more.